**Questions and answers: who can reach a custom Agent Skill?**

A custom Agent Skill is a package of instructions and resources that you write for Claude. The boundary around it differs by product.

*What is the boundary on the Claude API?*
It is the workspace. Once a Skill is uploaded, all members of that workspace can access it.

*Does a workspace mark the same boundary on Claude Models on Google Cloud (Anthropic managed)?*
No. Ownership and access come apart on that platform. Each Skill belongs to one workspace, while an IAM role (Google Cloud's way of granting permissions) takes effect across every workspace in the Google Cloud project. Workspaces consequently do not divide who can read, use, or manage Skills.

*Two teams on that Google Cloud platform should each manage only their own Skills. What layout works?*
Give each team its own Google Cloud project. Two workspaces inside one project would leave a role granted there applying to both teams' Skills.

*What are the options in Claude Code?*
The directory sets the scope. A Skill in `~/.claude/skills/` is personal, and a Skill in `.claude/skills/` belongs to the project. Claude Code plugins provide a further way to share Skills.

*Does sharing a Skill on one product share it on the others?*
It does not. A workspace-wide API Skill is absent from claude.ai, a claude.ai upload has to be repeated for the API, and Claude Code's filesystem Skills stand apart from both. Each surface where you want the Skill needs its own upload and upkeep.